Versioning through the `anthropic-beta` header, with no date in the `type` string, is how one Claude API server tool differs from most: the MCP connector, declared as `mcp_toolset`. A request that uses it sends `mcp-client-2025-11-20`, `mcp-client-2026-09-15` or `mcp-client-2026-11-21`, picking a value accepted on the platform it targets. One other tool that runs on Anthropic's infrastructure also depends on a beta header, although its type is dated: `advisor-tool-2026-03-01` goes with the advisor tool, `advisor_20260301`.